**How long should sentences be when Claude copy-edits a Clinical Trial Forecast report, and when does it use bullets?**

The copy-editing prompt of Anthropic's Clinical Trial Forecast skill sets the general sentence length at 12–22 words, with one idea per sentence. It also asks for active voice, no filler adverbs, and abbreviations defined once, in place.

The choice between bullets and prose depends on the content. Claude uses bullets wherever the material is a list of facts, groundings or options, and each bullet is one full sentence. Prose appears only where an argument needs it. The prompt's one-word label for this result is "Crisp".